**My Claude Code PermissionRequest hook does `exit 2` to reject a tool call, but nothing gets rejected. What am I missing?**

Exit code 2 is not treated as a decision for the `PermissionRequest` event. This hook fires when Claude Code is about to ask you whether a tool may run, and it can answer on your behalf, either granting or refusing. To do that, it has to return a `decision` object in its JSON output, next to any of the JSON output fields that every hook can use. Replace the `exit 2` with output like this:

```json
{
  "hookSpecificOutput": {
    "hookEventName": "PermissionRequest",
    "decision": {
      "behavior": "deny"
    }
  }
}
```

Approving works the same way, with `"allow"` as the `behavior`.